An analytics lead named Dmitri wants Claude to fetch files from Google Cloud storage, and he'd also like it to use the same access for a web app on his company's own domain.

Only the first part fits. When connecting a Google Cloud identity in Claude Tag, the **Allowed Google hosts** field lists the hosts Claude needs, and every entry must be one of these:

- `googleapis.com`
- a subdomain of `googleapis.com`, such as `storage.googleapis.com`
- a subdomain of `clients6.google.com`

His company domain matches none of them, so he enters `storage.googleapis.com` alone.

Dmitri also weighs one point before choosing: Google API hosts serve every Google Cloud project, so allowing a host doesn't confine Claude to his project. By default Claude can reach a resource in any project that grants the identity access, including projects outside his Google Cloud organization.